**Show me the Python setup for uploads with the Claude browser toolset.**

This works with the Anthropic Python SDK's browser toolset (beta), assuming `MyBrowser` is your driver class and it implements `file_upload`:

```python
from anthropic.tools.browser import BetaLocalFilePolicy

browser = MyBrowser(
    backend,
    configs={"file_upload": {"enabled": True}},
    confirm=make_confirm(),
    url_policy=url_policy,
    file_policy=BetaLocalFilePolicy(
        upload_roots=["/task/uploads"],
        download_dir="/task/downloads",
        expose_download_paths=False,
    ),
)
```

`configs` switches on `file_upload`, which is off by default. `make_confirm()` is your own function returning a callable that answers `True` to run a call or `False` to refuse it. That `confirm` argument is mandatory once `file_upload` is enabled. `url_policy` is your check on `navigate` URLs. The file policy limits uploads to `/task/uploads`, names the download directory, and keeps download paths out of the state report.